**Q: Once we stop calling Claude with a customer's API key and bill them through a link, whose organization settings govern the traffic?**

Yours. With Linked billing, the requests run in your organization even though the customer pays, so your rate limits and your data terms apply. These four things from the customer's own organization don't apply to those requests:

- zero data retention
- a business associate agreement (BAA)
- customer-managed encryption keys (CMEK)
- an IP allowlist

Weigh this before you move a customer off their own Claude API key, alongside the other cost: you pay for the features that can't bill a customer. Linked billing is part of Claude Platform OAuth, a Beta Service whose endpoints, parameters and behavior can change, and it might not be suitable for production use.